**Canto's agents and support tickets**

Canto's agents, which the digital asset management company built on Claude, handled half of its support tickets, according to CEO Wain Kellum. He also said the agents picked up some tickets on their own, generating the code and committing it. Kellum gave these details in Anthropic's "Voice of the CEO" customer interview when he was asked how he knew that the company's move to an agent-based operating model was actually working.